The Go method `StreamEvents`, reached through `client.Beta.Sessions.Events` in the Anthropic Go SDK (`github.com/anthropics/anthropic-sdk-go/v2`), returns a stream of a Claude Managed Agents session's events delivered over SSE (server-sent events). It takes three arguments: a context, the session's ID, and an `anthropic.BetaSessionEventStreamParams` value, which can be empty. The call sits under the SDK's `Beta` namespace. Defer `Close()` on the returned stream right after opening it.

```go
stream := client.Beta.Sessions.Events.StreamEvents(
    ctx,
    session.ID,
    anthropic.BetaSessionEventStreamParams{},
)
defer stream.Close()
```

Only events that occur after the stream opens are delivered on it.